Tomás is a freelance translator who pays for Claude Pro, drafts in Claude.ai on his laptop, and tidies up his portfolio site with Claude Code. He read that Anthropic keeps prompts and outputs for 30 days on some models and wonders whether his account now works differently.

What he read about is Anthropic's retention policy for covered models, meaning Mythos-class models and future models of similar capability that Anthropic designates. It has an effective date of June 9, 2026. Consumer plans (Claude Free, Pro, and Max) are unaffected across the web, desktop, and mobile apps, including Claude.ai and Claude Code. The reason is that Anthropic already retains inputs and outputs on these surfaces. The change concerns only organizations that use zero data retention, so Tomás has no setting to adjust.